**Q: Writing an MCP client. Missing resource: check only -32602?**

Not while the transition is under way; check two codes. SEP-2164, the Model Context Protocol (MCP) proposal created on 2026-01-28 that moved the resource-not-found error from `-32002` to `-32602` (Invalid Params), says in its migration path that clients SHOULD handle both `-32602` and `-32002` as resource-not-found during the transition. `-32602` is the canonical value, while `-32002` is the earlier recommendation that the C#, Rust, Java, Go and PHP SDKs were returning when the proposal was written. Since SEP-2164 is preserved as accepted and omits later protocol changes, the current MCP specification and its changelog are the authority on today's requirements.